A top-down bitmap is what the Zoom plugin's GDI example wants when it draws Zoom Video SDK raw frames on Windows, and it gets one by negating the frame height. Three other fields complete the pixel description: one plane, 24 as the bit count, and `BI_RGB` as the compression value.

```cpp
bmi.bmiHeader.biHeight = -height;  // Negative for top-down
bmi.bmiHeader.biPlanes = 1;
bmi.bmiHeader.biBitCount = 24;
bmi.bmiHeader.biCompression = BI_RGB;
```

All four values belong to the `BITMAPINFOHEADER` held in `bmi.bmiHeader`, where `bmi` is a `BITMAPINFO`. The partner-built Zoom plugin carrying this example lives in Anthropic's knowledge-work-plugins repository.